**Workflow concurrency on a self-hosted Claude Managed Agents server**

Dynamic workflows, a beta feature of Claude Managed Agents, let an agent handle a large task by writing a script that starts many agents and combines what they return. A self-hosted server executes that script in the background as a workflow run. The script itself runs inside the server's process, and the agents that it starts run as threads of the same session.

How many of those agents work at the same moment depends on the setting `scheduler.max_concurrent_turns`. At its default, each server runs as many as 128 workflow agents at once.

This allowance is additional. A server also handles 128 other turns, and the workflow agents run on top of those turns without replacing them. A fully busy server at the default can therefore be carrying 128 workflow agents and 128 other turns together, so a capacity plan has to account for both.

The concurrency figure differs from the size of a run. By default, one run can start 1,000 agents and last about a day, while 128 is the number of workflow agents that one server runs simultaneously.

When runs often come close to 128 concurrent workflow agents, each server should have 4 vCPUs and 8 GiB of memory. A deployment that uses the Files API adds 1 GiB to that amount, for 9 GiB per server. The recommendation applies to every server individually, and the condition for it is that runs approach the limit often.